Three copies of a subtitle-translation worker start with the same saved identity token. The first gets access to the Claude API, and the other two are turned away, although the token is correctly signed and hasn't expired.

The workers use Workload Identity Federation, which exchanges an identity provider's JWT for a short-lived Anthropic access token. By default, a JWT that carries a `jti` claim is single-use, so every exchange needs a JWT that has never been exchanged before. The first worker spent the token, and the later attempts failed with the reason `jti_reused`.

To confirm the diagnosis, open the authentication history page in the Claude Console at `platform.claude.com/keys/workload-identity?tab=history`, where that reason appears. The fix is to give each worker its own JWT, with a new one for every exchange.